The `claude-security --tui` view of the Claude Security plugin lists six scan stages (Setup, Inventory, Sweep, Research, Panel and Report) and highlights whichever one is running. Its top part gives the repository, the branch, the sandbox state and the time since the start. Panels cover agents, components, verifier votes, the scan target and the narration, a log of what the scan does. Counts report files and lines read, agents, tokens, leads and candidates, as many of them as fit.